**I always set `HTTP_PROXY`, `HTTPS_PROXY` and `NO_PROXY` together. Same for the Claude Enterprise MCP tunnel stack?**

No, this stack takes only `HTTPS_PROXY`, which you give to the setup component and the tunnel client when your network has a forward proxy. Its value must begin with `http://`, as in `http://proxy.example.corp:3128`, despite the variable's name. Leave `HTTP_PROXY` unset. `NO_PROXY` isn't needed either, since the forward proxy carries only the stack's connections to Anthropic.

If your forward proxy demands credentials, the preferred approach is a proxy rule that allows the tunnel stack to pass without them.